**Q: Java shop here, with some `ant` CLI workers. Will memory stores mount in our self-hosted Managed Agents sandboxes?**

Neither option mounts them. On a Claude Managed Agents self-hosted environment, the worker has to download and sync each memory store, and only the Python, TypeScript and Go SDK workers do that. The `ant` CLI worker doesn't, and the C#, Java, PHP, Ruby and Rust SDKs don't either.

For sessions with stores attached, run `EnvironmentWorker` from one of the three supported SDKs. With one container per session, make the entrypoint its single-item method (`handle_item()`, `handleItem()` or `HandleItem()`) in place of `ant beta:worker run`. The feature isn't available on Claude Platform on AWS or Claude Models on Google Cloud (Anthropic managed).